`anthropic-dangerous-direct-browser-access: true` is the header that lets the Claude API accept a request sent directly from a browser. Such a request is cross-origin (CORS), and the API accepts it only with this header included.

```
anthropic-dangerous-direct-browser-access: true
```

The header has two limits. Some organization and workspace settings block browser requests even when it is present. It also does nothing to hide the API key, which anyone who uses the page can read from the page's code.